Two cofounders building a grant-writing assistant for nonprofits want to rehearse the step where a customer connects an organization to pay for its own Claude usage. They have no customers yet and wonder whether they must recruit an outside company first.

An outside company isn't required at this stage. Their product is a Linked billing app, part of the Claude Platform OAuth beta. A test user, meaning a person named on the app's **Test users** list, links an organization where they hold the Admin or Billing role. Until the app is live, that organization can be the one that owns the app.

A cofounder with either role can be added as a test user and link their own organization, which pays real charges for requests billed to it. If Anthropic has limited their organization to billing customers, that link works only in the **Testing** status.